"So now we see every access, and sooner?" a product manager at an event-photography platform asks after a developer switches on cryptographic checks of Anthropic's access records.

The developer has to say no on both counts. The Access Transparency transparency log on Claude Platform (beta, read through the Compliance API) is an append-only signed record with one guarantee: what Anthropic committed to the log has not changed since. It offers no proof that every access was recorded, and none that a recorded event describes the access accurately.

Using the log also leaves Access Transparency itself as it was. The feature covers the same things, and events arrive on the same schedule, appearing on the Activity Feed within 2 business days of the access. The developer's status message for a passing run should say that committed events are unchanged, and stop there.